`python-pptx`, `Pillow`, `defusedxml` and `lxml` are the four pip packages named as dependencies of the pptx skill in Anthropic's anthropics/skills repository. The skill ties them to its slide_text, thumbnail, clean and validate scripts. Those scripts are found, relative to the skill's directory, at `scripts/slide_text.py`, `scripts/thumbnail.py`, `scripts/clean.py` and `scripts/office/validate.py`.